Players of a board-game companion app ask rules questions mid-game, and the table waits until the full ruling arrives from the Claude API. The developer cut the system prompt in half, and the bill dropped while the wait barely moved.

When the wait that matters is the whole task, most of the time usually goes to writing output, and a shorter prompt mostly saves cost. A Claude model writes output tokens one at a time, so every token it doesn't write comes off the time to finish. Thinking tokens count too.

The lever here is fewer output tokens. The developer can specify a short shape for rulings, remove any request for reasoning in the reply, or try a lower effort level, the setting for how many tokens the model spends. Each of these changes what the model writes, so each needs a check on the app's eval, its quality test set.